### What color is the logo in the Claude button, and how is it drawn?

*Our build tooling rewrote my inline SVG and I want to restore the original values.*

In Anthropic's samples for the Claude Platform OAuth sign-in and Linked billing buttons, the logo is a single SVG `<path>` with `fill="#D97757"`. It sits in this wrapper:

```html
<svg xmlns="http://www.w3.org/2000/svg" viewBox="0 0 24 24" width="20" height="20" aria-hidden="true">
  <!-- one <path fill="#D97757"> element with the logo's d attribute -->
</svg>
```

Check that `viewBox` is `0 0 24 24`, that `width` and `height` are each `20`, and that `aria-hidden` is `true`. The long `d` value, which starts with `M11.376 24L10.776 23.544`, is left out above, so copy it whole from the sample. Claude Platform OAuth is a Beta Service that can change and might not be suitable for production use.